**Fetching an organization's total cost from September 1, 2026 with curl**

To see what an organization has spent starting at `2026-09-01T00:00:00Z`, send a GET request to `api.anthropic.com` with that timestamp as `starting_at`. Without `group_by[]` or `time_bucket_width`, one row aggregates the whole range. The endpoint is the Claude API's Get Cost By Dimension, which is in beta, accepts an Admin API key or a key scoped to `read:analytics`, and is unavailable when HIPAA readiness is enabled.

```bash
curl -G https://api.anthropic.com/v1/organizations/analytics/cost \
    -H 'anthropic-version: 2026-10-21' \
    -H 'anthropic-beta: analytics-usage-cost-2026-08-24' \
    -H "Authorization: Bearer $ANTHROPIC_API_KEY" \
    -d 'starting_at=2026-09-01T00:00:00Z'
```